**Authentication libraries and the Sign in with Claude token request**

An authentication library usually makes its own token request as part of a sign-in. In Sign in with Claude (beta), that is the step where an authorization code is exchanged for an ID token at `https://auth.claude.com/v1/oauth/token`. Swapping the library's request for one you wrote carries a risk: the library might then skip security checks. Find out how your library behaves before making that substitution.